**What do people actually practice in PwC's Claude Code training?**

They work through a simulated day in the life built around three key tasks that PwC does often, according to partner Ussama Baggili's Q&A with Anthropic. The first is responding to proposals. The second is producing functional and technical specs for the things the firm is going to build. The third is building applications or mobile applications. A coach plugin that PwC built for Claude Code walks trainees through their first prompt, and the session for 400 leaders and consultants covered all three tasks in about an hour.